**Completing a past bash command in Claude Code**

Retyping a bash command in full became avoidable in Claude Code 2.1.14. A partial command followed by the Tab key is filled in from the user's own bash command history. This completion works in bash mode (`!`), and the Claude Code changelog calls the feature history-based autocomplete.